**Why dozens of installed Agent Skills stay affordable**

Installing dozens of Agent Skills in an agent does not fill the model's context with dozens of instruction sets. What loads up front is a short entry per skill, containing its name, its description and optionally the path to its `SKILL.md` file, and each entry costs about 50-100 tokens. Full instructions are paid for only when a skill is actually used in the conversation. The compact list made up of those entries is called the skill catalog.